Staff at a regional engineering consultancy kept asking their IT lead, Hana, for a place in the desktop app to simply have a conversation with Claude. The firm runs Claude Desktop as a third-party (3P) deployment, where Hana controls features through managed configuration, the settings that an administrator provisions for the app.

The feature that fits is the Chat tab. Claude Desktop v1.13576.0, released on 2026-06-16, added the Chat tab to 3P deployments as a beta feature, controlled by the `chatTabEnabled` managed configuration key. Hana sets that key in the firm's managed configuration to decide whether staff get the tab.

Running code on attachments is not part of that key. The release put it under a separate key that was off by default, `chatCodeExecutionEnabled`, which v1.14271.0 (2026-06-18) renamed to `chatAdvancedFileAnalysisEnabled`.